A skill in Claude Code doesn't have to be a folder on your machine; a server can deliver it, with Claude fetching the skill's supporting files from that server in the form of MCP resources. Check your version first: v2.1.347 is the minimum when the skill comes from a claude.ai connector, and v2.1.331 is the minimum for the feature in general. These are skills from MCP servers.